Luis, a video editor, has a weekly job in the Claude tab that clears old exports from a folder. He approved the deletions, and a month later the job asked him again. His administrator had never configured any time limit.

This is the default in Claude Desktop on 3P. A scheduled task in the Claude tab keeps its approval to delete files in a folder for a limited time, which the key `mcpScheduledTaskApprovalLifetimeDays` controls. While the key is unset, the approval lasts 30 days. If the administrator sets a number of days, such as `90`, it lasts that long. The key requires Claude Desktop 2.7032.0 or later.

In two cases the prompt doesn't offer the approval and stored approvals aren't used: when the key is `0`, and when the key is unset and `mcpPersistentAlwaysAllowEnabled` is `false`.